**Waiting for web searches to refill in Claude Code**

About 100 WebSearch calls per hour come back to an interactive terminal session in Claude Code v2.1.290 or later, so waiting is one way to get more searches after hitting the limit. That pace is adjustable. For 50 calls per hour, for instance:

```bash
export CLAUDE_CODE_WEB_SEARCH_REFILLS_PER_HOUR=50
```

The value of `CLAUDE_CODE_WEB_SEARCH_REFILLS_PER_HOUR` is expressed in calls per hour.